**Choosing a region before using fast mode on Agent Platform**

To prepare Claude Code for fast mode (quicker responses at a higher price per token) on Google Cloud's Agent Platform, a user places the model in a supported location: global, or the US or EU multi-region. That choice is made in the shell ahead of launching Claude Code, with one environment variable per model. This example selects `global` for both:

```bash
export VERTEX_REGION_CLAUDE_FABLE_5_2=global
export VERTEX_REGION_CLAUDE_5_6_OPUS=global
```

Fable 5.2 reads the first variable, `VERTEX_REGION_CLAUDE_FABLE_5_2`, and Opus 5.6 reads the second, `VERTEX_REGION_CLAUDE_5_6_OPUS`.